The 503 "Captured content is temporarily unavailable. Try again shortly." from the Compliance API local session messages endpoint does not reveal its cause. Its wording is identical for a transient failure and for a customer-managed encryption key that cannot decrypt the content. Recurrence for the same organization is the only sign that the key is responsible. Checking for `not_captured` does not help with the diagnosis, because the API never uses that value to report an unusable key.